Account balances for a month-end close, along with a business's country, currency and fiscal year start, can be read directly rather than exported when the ledger is Zoho Books. Balances come from `list_chart_of_accounts` with `showbalance`, and the other three come from the organisation record. Also readable are customers and vendors (with a 1099 flag), bank and cash accounts (balances plus an uncategorised count), expenses, purchase orders, customer payments, sales orders, estimates and invoices. The month-end-prep skill of Anthropic's Small Business plugin lists all of these as held by the Zoho Books connector.